**Scopes in the Zoom plugin's Meetings reference**

The Meetings reference (`meetings.md`) in the partner-built Zoom plugin, part of anthropics/knowledge-work-plugins, carries a caution about Zoom API scopes. It notes that scope names are defined per operation and that they frequently use granular scope names. Its instruction follows from that: "Check the API Hub operation page for the exact scopes before implementation." The API Hub here is Zoom's official API Hub, whose OpenAPI document the reference mirrors.